**CallToolRequest and CallToolResult**

`CallToolRequest` is the Model Context Protocol (MCP) message with which an MCP client tells an MCP server to run a specific tool with given arguments. The MCP server answers with a `CallToolResult`, which holds the execution results. With an MCP server for GitHub, for example, a `CallToolRequest` can run a tool that fetches a user's repositories, and the repository data comes back in the `CallToolResult`.